**A business customer goes by a brand name that differs from its registered one. Which goes in `name` on the Claude API user profile, and is anything off-limits in there?**

Use the registered one. If you send `name`, it should hold the end customer's real-world name, and for a company that means its legal name, if you know it. The field is optional, so you can also omit it.

As for off-limits content, never include protected health information (PHI) in a user profile. The user profiles API isn't a HIPAA-eligible service, and the rule covers the whole user profile, including `name`, `metadata` and `external_user_details`.